The "monthly budget used up" email from a lawn-care scheduling app has never been sent, although its Ruby code has a branch for it. That branch sits below the general rate-limit branch. In the Claude API's Ruby SDK a class also catches its subclasses, so the broader branch takes the error first. Swapping the two fixes it:

```ruby
begin
  # call the Messages API
rescue Anthropic::EnforcedSpendLimitReachedError
  # spend cap reached: send the email
rescue Anthropic::Errors::RateLimitError
  # any other 429
end
```

Java and PHP follow the same rule: put the narrower class above the broader one. Rust reaches the same ordering another way, because the first matching arm wins and the narrower pattern has to lead. The Go SDK has no hierarchy of error classes at all. Its single error type is `*anthropic.Error`, and code compares that value's fields instead of catching a class.